**`ekey_` IDs**

`ekey_<id>` is the form of an external key ID on Claude Platform. It arrives in the `id` field of the response when the Admin API creates an external key for a customer-managed encryption key (CMEK). The same object carries `"type": "external_key"` and the `display_name`. Both remaining setup calls, validating the key and attaching it to a workspace, take this ID.

```json
{
  "type": "external_key",
  "id": "ekey_<id>",
  "display_name": "<friendly-name>"
}
```